An idle-looking frontend in a Zoom RTMS application should send the developer to the backend bridge, which is not connected, and away from the RTMS source. Errors during handshake or authentication have different suspects, namely the wrong session ID field or the wrong pair of credentials. The partner-built Zoom plugin for Claude records both diagnoses in the Fast Decision Tree of its RTMS 5-Minute Preflight Runbook, the file `skills/rtms/RUNBOOK.md`.